**Three ways a provider upgrade damages stored state**

Quiet corruption is one risk when a Terraform provider's schema changes: a `StateUpgrader` that drops or reinterprets a value causes it. Outright failure is another, and follows from raising the schema `Version` without an upgrader from each earlier version. A third arises when an attribute changes type or shape with neither a `Version` bump nor an upgrader, so decoding can fail for all existing resources or produce something different. All three stem from Terraform storing the old provider's values and decoding them against the new schema at the next plan, as the Anthropic Terraform provider's REVIEW.md describes.